Election night is the heaviest shift of the year for a newsroom's fact-checking tool. The company signed a capacity commitment with Anthropic for its Claude Opus 4.7 workload, and the operations plan for that night assumes the arrangement follows the tool to whichever model it uses. Engineers want Claude Opus 5.6 in place beforehand.

The commitment in question is for Priority Tier, and the plan shouldn't count on it after the move. Teams with a commitment that migrate to Claude Opus 5.6 from Claude Opus 4.8, Opus 4.7, Opus 4.6, Opus 4.5 or Opus 4.1 should plan capacity without Priority Tier. The newsroom needs to redo its peak sizing on that basis. On the Claude API, it should also move heavy traffic to Claude Opus 5.6 gradually, so the switch needs to begin well ahead of the big night.